Hannah's Windows app for interior design consultations needs to dial clients in by telephone, swap floor plans and let people draw on shared images. She is checking which events exist for these smaller features.

They are part of `IZoomVideoSDKDelegate`, the C++ event interface of the Zoom Video SDK for Windows, as listed in the Windows API reference of the Zoom plugin in Anthropic's knowledge-work-plugins repository. There are two phone callbacks, two file transfer callbacks that each take a `const FileTransferStatus& status`, and three annotation callbacks, one spelled `onAnnotationHelperActived`. Single callbacks cover multi-camera streams, CRC device calls and the video alpha channel. All are pure virtual, so Hannah implements even those her app does not use.

```cpp
virtual void onInviteByPhoneStatus(PhoneStatus status, PhoneFailedReason reason) = 0;
virtual void onCalloutJoinSuccess(IZoomVideoSDKUser* pUser, const zchar_t* phoneNumber) = 0;
virtual void onSendFileStatus(IZoomVideoSDKSendFile* file,
                             const FileTransferStatus& status) = 0;
virtual void onReceiveFileStatus(IZoomVideoSDKReceiveFile* file,
                                const FileTransferStatus& status) = 0;
virtual void onAnnotationHelperCleanUp(IZoomVideoSDKAnnotationHelper* helper) = 0;
virtual void onAnnotationPrivilegeChange(IZoomVideoSDKUser* pUser,
                                        IZoomVideoSDKShareAction* pShareAction) = 0;
virtual void onAnnotationHelperActived(void* handle) = 0;
virtual void onMultiCameraStreamStatusChanged(ZoomVideoSDKMultiCameraStreamStatus status,
                                             IZoomVideoSDKUser* pUser,
                                             IZoomVideoSDKRawDataPipe* pVideoPipe) = 0;
virtual void onCallCRCDeviceStatusChanged(ZoomVideoSDKCRCCallStatus status) = 0;
virtual void onVideoAlphaChannelStatusChanged(bool isAlphaModeOn) = 0;
```